A model that still answers requests is not necessarily safe to keep building on. An application whose calls to `claude-opus-4-5-20251101` succeed is using a model in its final stretch, which began with deprecation on November 23, 2026 and ends with retirement on January 22, 2027. That model is Claude Opus 4.5. The window between those two dates is the time left for finishing a migration, and the destination that Anthropic recommends is Claude Opus 5.6.